**Denying reads of `./.env` in the default Claude Code managed settings**

To deny reading `./.env` in its default Claude Code managed settings, a Claude Enterprise organization puts `"Read(./.env)"` in the `deny` array under `permissions` and posts the document to the beta endpoint Update RBAC Group Default Claude Code Managed Settings. Whatever document was stored earlier is replaced. The bearer token is an organization-level Admin API key scoped `write:claude_code_managed_settings`.

```bash
curl https://api.anthropic.com/v1/organizations/claude_code/managed_settings/rbac_group_default \
    -H 'Content-Type: application/json' \
    -H 'anthropic-version: 2026-10-21' \
    -H 'anthropic-beta: ce-claude-code-managed-settings-2026-10-06' \
    -H "Authorization: Bearer $ANTHROPIC_API_KEY" \
    -d '{
          "settings": {
            "permissions": {
              "deny": [
                "Read(./.env)"
              ]
            }
          }
        }'
```